On Monday, the only engineer at a pottery-class marketplace writes down three wishes. She wants to hand off a tedious refactor of the checkout code. She wants a studio-onboarding agent that lives on the server she already runs. She also wants a listing-cleanup agent that she does not have to host.

Each wish maps to a different Anthropic product:

- **Claude Code** takes the refactor. It is an agentic coding tool for delegating coding tasks to Claude.
- **The Claude Agent SDK** suits the onboarding agent, because it builds agents that run in a process she operates herself.
- **Claude Managed Agents** suits the cleanup agent, because it runs agents in Anthropic's managed infrastructure.

All three supply the agent loop, tool execution, and runtime. Between the last two, the deciding question is where the agent runs: in her own process or on Anthropic's infrastructure.